A localization tool for mobile games routes short strings to `claude-haiku-4-5-20251001` and long story text to `claude-opus-4-8`. Its lead wants publishers to pay for their own usage and needs to know whether either model has to be swapped.

Both can stay. Linked billing, the beta Claude API feature that bills an app's usage to a customer's Claude organization, supports these models:

- Fable: `claude-fable-5-2`, `claude-fable-5-1`, `claude-fable-5`
- Mythos: `claude-mythos-5-2`, `claude-mythos-5-1`, `claude-mythos-5`, `claude-mythos-preview`
- Opus: `claude-opus-5-6`, `claude-opus-5-5`, `claude-opus-5`, `claude-opus-4-8`, `claude-opus-4-7`, `claude-opus-4-6`, `claude-opus-4-5-20251101`
- Sonnet: `claude-sonnet-5-6`, `claude-sonnet-5-5`, `claude-sonnet-5`, `claude-sonnet-4-6`
- Haiku: `claude-haiku-5-5`, `claude-haiku-4-5-20251001`

If the team later adds a third route, it should check the exact model ID against these 20 before billing that traffic to a publisher.